**Does my self-hosted sandbox worker have to run around the clock?**

*We only start a few Claude Managed Agents sessions a day. Keeping a worker polling 24/7 for our self-hosted sandbox feels wasteful. Is there another way?*

There is: webhook-driven wake. In a Managed Agents environment created with `config.type: "self_hosted"`, tools execute on your infrastructure, and a worker pulls work items from Anthropic's work queue. The always-on version is `EnvironmentWorker.run()`, which loops until cancelled. With webhook-driven wake you drop that loop and subscribe to the `session.status_run_started` webhook. Your code begins working through the queue only when that event announces that a session run has started, and it stops polling once the queue is empty. The SDK helpers for webhooks and work items sit under the `client.beta` namespace in Python and TypeScript.